**Why an Okta user is removed from a Claude organization on signing in**

A person can sign in to Claude through Okta and be removed from the organization at that login. The cause to check is a sign-in that includes none of the Okta groups mapped to a Claude role or seat type. One way this occurs is that the Okta SAML app lacks the "groups" Group Attribute Statement, so no groups are sent; that statement's filter should include every mapped group. The removal is the behavior of JIT provisioning, which creates accounts at first SSO login, when Enable group mappings is on.